Despite the name, async tools on the Claude Messages API have nothing to do with async functions such as Python's `AsyncAnthropic` or `@beta_async_tool`. Threads are enough for the background work, and Anthropic's example loop uses a `ThreadPoolExecutor` from `concurrent.futures`. What the program does need is to survive a brief overload while that work is in progress, and the Python SDK's 2 default retries may run out. The loop therefore builds an ordinary synchronous client with `max_retries=10`:

```python
client = anthropic.Anthropic(max_retries=10)
response = client.messages.create(model="claude-opus-5-6", max_tokens=16000, tools=tools, messages=messages)
```